**Two meanings of "agent" in finance work**

"Building Long-Running Agents for Finance with Rogo and Claude" is a webinar, available on demand, in which Anthropic and Rogo explore what makes long-running, event-based agents possible and how Rogo brings them into real financial workflows. Its featured speakers are Nathan Wu, who works in Applied AI at Anthropic, and Strib Walker, Head of Product at Rogo.

The webinar's description opens with a problem of capacity. During earnings season, it says, an analyst who covers around 20 companies can't attend every call. Much of the remaining work is manual and repetitive. The two examples given are coordinating across several parties and entering the same data again and again.

Against that background, the description separates two ideas that share the word "agent." The first is the one that many teams still hold: an agent is a watchlist alert that sends a notification. The second is the long-running, event-based agent, which the description says works differently and characterizes by three behaviors:

1. It runs in the background.
2. It wakes up when something happens.
3. It carries work forward without someone prompting it.

The name can be read against this list. "Event-based" corresponds to waking when something happens, and "long-running" corresponds to staying in the background and continuing the work. What the description credits to the watchlist alert is a notification. What it credits to the second kind of agent is progress on the work itself, made without a prompt from a person.